A marina's berth-assignment bot explains docking changes to boat owners with Claude, and it authenticates through Okta. Its developer assumes that a field with "prefix" in its name wants a shortened ID followed by an asterisk, so his draft reads `0oa1b2*`.

The field is `subject_prefix`, part of the `match` block of a federation rule in Workload Identity Federation (WIF), which exchanges an Okta JWT for a short-lived Anthropic access token. To pin one service app, the value is that app's complete Client ID with no trailing `*`. Okta generates the Client ID when the API Services app integration is created, and it sets the token's `sub` claim to it for `client_credentials` requests. The corrected line looks like this:

```json
"subject_prefix": "0oa1b2c3d4e5f6g7h8i9"
```

Exactness matters here because other service apps on the same Okta authorization server carry the same issuer.